`anthropic-workspace-id` is the request header that names a workspace in a call to the Claude API. It becomes mandatory when the Developer API key behind the call was created in the Claude Console with **Scope** set to **Organization**. **Scope** is the setting for which workspace a key works in, and **Organization** is the value meant for a key that needs several workspaces. The requirement applies to every Claude API request sent with such a key, not just the first one.